For the `nda-review` skill in the commercial-legal plugin of Anthropic's claude-for-legal repository, the criteria for rating a non-disclosure agreement GREEN, YELLOW or RED come from the team's own config. Before triaging anything, Claude is told to read this path:

```
~/.claude/plugins/config/claude-for-legal/commercial-legal/CLAUDE.md
```

Inside that file it goes to `## Playbook`, then the matching side (sales or purchasing), then `NDA triage positions`, which decides the ratings for that team on that side.